**Q: I figured I'd be extra safe and stack both output guardrails in each Claude API call: a structured outputs schema plus citations. Good plan?**

That combination isn't available: citations and structured outputs can't be used together in one request. For a non-promptable offering, they are two separate ways to limit output. Structured outputs suit a product that returns your own data, with Claude supplying values such as product IDs for your code to look up. Citations suit a product that replies in sentences, where Claude answers only from your content and you check each reply against it before display. Decide per request which kind of response the end customer will see and use the matching guardrail.